**Design note: tracking Claude Tag Bundle attachments in a sync job**

*Context.* A scheduled job keeps a list of Slack channels and workspaces attached to a Claude Tag Bundle, using the Claude API's beta Attach Bundle endpoint. Each call returns a Bundle Target (`BetaClaudeTagBundleTarget`), an object that stands for one Bundle attached to one Slack channel or one Slack workspace.

*Decision 1: call attach without checking first.* When the Bundle is already attached to the given channel or workspace, the endpoint returns the existing Bundle Target. The job can therefore run through its whole list every time, and repeat a call whose outcome it did not see, without a separate lookup.

*Decision 2: key local records on the Bundle Target's `id`.* The `id` starts with `btgt_` and no two Bundle Targets have the same one. It is also stable: a given Bundle and target always produce the same `id`, even when the Bundle is detached and attached again later. One consequence is that the `id` identifies the pairing and cannot tell a first attachment from a later one.

*Decision 3: never parse the `id`.* It is opaque. The job stores and compares it as a plain string and does not try to derive the Bundle or the Slack target from it.

*Decision 4: tolerate unknown target types.* The union has two members, a Slack channel target and a Slack workspace target, but more types of target can be added. The job branches on the object's `type` and skips, with a log line, any value it does not recognize.